The address mcp.makebox.ai is what the Review Replies for Etsy plugin connects to. That plugin, offered in the Claude marketplace, has Claude draft replies to an Etsy seller's reviews and report what buyers praise or complain about most. The connection to mcp.makebox.ai is made by the connector bundled with the plugin, which is named Makebox.